**Decision Guide: Choosing a Tool in the Lumin Extension for Claude**

The Lumin extension in the Claude marketplace provides seven tools, each a named operation for working with users, workspaces, signatures or files in Lumin. The task at hand determines which one applies.

**When the task concerns a person or a workspace,** two account tools apply.

- To access a user's profile, choose `get_lumin_user_information`.
- To see which Lumin workspaces a user has, choose `get_workspace_list_of_user_on_lumin`.

**When the task concerns a signature request,** three tools apply, and together they cover a request from start to finish.

- A new request goes out through `send_signature_request_on_lumin`.
- An existing request is retrieved with `get_signature_request_on_lumin_by_id`.
- An existing request is canceled with `cancel_signature_request_on_lumin_by_id`.

The two tools whose names end in `_by_id` pick out a single signature request by its ID. Retrieving and canceling therefore both start from knowing which request is meant. The sending tool has no such suffix in its name.

**When the task concerns a file,** the remaining two tools apply.

- For an upload, the tool is `upload_file_to_lumin`.
- For turning Markdown into a PDF, the tool is `lumin_markdown2pdf`.

The first word of a name offers a quick check on the choice. Three of the seven names begin with `get`, and those tools fetch a profile, a workspace list or a signature request. Three others begin with `send`, `cancel` and `upload`. The Markdown converter is the only one whose name begins with `lumin`.